**Q: How do I stop Claude from reasoning before it replies? Messages API.**

Send `thinking: {"type": "disabled"}` in the request. It switches off thinking, the step in which Claude works through a problem before writing its answer, but only on models that accept the `"disabled"` value, and just a few do. Check that your model is one of them before you rely on this setting.

```json
{"thinking": {"type": "disabled"}}
```

If your goal is lower cost or less waiting, lowering effort is the better first step. Effort governs how readily and how deeply Claude thinks. The `"disabled"` option belongs to the Messages API; in Managed Agents, thinking is always on.